**A half-read stream keeps a message thread busy**

A command-line tool prints Claude's reply as it streams, and the user interrupts it midway. The tool uses message threads, a beta feature behind the `message-threads-2026-08-12` header, so simply ignoring the rest of the stream is a mistake. Normally the SDK helper records the response at the `message_stop` event, which requires reading to the end. When that won't happen, end the stream to release the thread for the following turn. TypeScript code leaves the loop or calls `abort()`, and Python code leaves its `with` block.